Send Events can block on the sandbox in some Claude Managed Agents sessions on Amazon Bedrock. If the session has no S3 resource and no S3 skills folder, the request can wait for the sandbox to start, and it can fail when the sandbox does not start.

```
POST /anthropic/v1/sessions/{session_id}/events
```

Sessions with an `s3_mount` or `s3_object` resource behave differently: there the request does not wait.